**Extending a cut-off reply on Claude Haiku 4.5 by prefill**

On the legacy Claude Haiku 4.5 (`claude-haiku-4-5`), output can be extended past one request's `max_tokens` cap by taking the content of the previous message and placing it in the next request as a closing assistant message. Ending a request this way is called assistant-message prefill. Only Claude Haiku 4.5 accepts it, and current models such as Claude Haiku 5.5 return a 400 error for it. The Claude Cookbook illustrates the method in its May 8, 2024 notebook "Sampling responses from Claude beyond the max tokens limit".